While writing an onboarding note for Claude Desktop on 3P (third-party) with Microsoft Foundry, a university help desk lead named Tunde gets stuck on one sentence. He wants to say who runs the model that staff will be chatting with, and a colleague insists the answer depends on a setting.

A setting does exist. Microsoft Foundry offers Claude models in two hosting options, Hosted on Azure and Hosted on Anthropic, and the administrator picks one when configuring the model deployment in Microsoft Foundry. The operator, however, is the same either way. Under both options Anthropic operates the Claude models and handles conversation data as an independent processor for Microsoft. Use of Claude through Microsoft Foundry is subject to Anthropic's data use terms. Tunde can therefore name Anthropic as the operator in his note, then ask whoever deployed the models which hosting option they selected.